A business associate agreement (BAA) signed with a new subcontractor flowing protected health information (PHI), without a matching refresh of the Notice of Privacy Practices, is a gap between practice and notice. New uses or disclosures, new routine categories and changed patient-rights mechanics are flagged against the same notice, which falls under 45 C.F.R. § 164.520. The comparison runs for a HIPAA footprint, that is, for a covered entity or a business associate. The tool that performs it is the policy-monitor skill in the privacy-legal plugin of Anthropic's claude-for-legal repository.